**I want a dashboard metric for "retries that got the credit". What do I count?**

Count the retry responses whose `usage.fallback_credit.status.type` equals `redeemed`. With the fallback credit beta (`fallback-credit-2026-07-01`) on the Claude Messages API, a retry that sent a refusal's token and had it applied contains this inside `usage`:

```json
"fallback_credit": { "status": { "type": "redeemed" } }
```

With the Python SDK, where `response` is the message returned by the retry:

```python
credit = response.usage.fallback_credit
applied = bool(credit) and credit.status.type == "redeemed"
```

Read the field on the retry, not on the refused response. A successful answer alone is no proof: in `best_effort` mode, a retry whose token failed is served anyway at the normal price. When the status is `redeemed`, the credited tokens appear under `cache_read_input_tokens` instead of `cache_creation_input_tokens`.